"AI Fluency for small businesses" on Claude Academy is written for small business staff across several roles: customer interactions, back-office management, supply chain operations, and leadership. It shows how the 4D Framework (Delegation, Description, Discernment, and Diligence) applies to common small business tasks. It also considers what implementing AI across a whole small business means.